**Why agent pods keep pointing at the old registry**

After a switch to a new image registry, agent pods in the Claude Agent SDK Kubernetes hosting cookbook can remain pointed at the previous one. Updating `$REG` and repeating the `sed` step that replaces `REGISTRY_URL` in the manifests isn't enough, since the gateway doesn't take the agent image from those files. When spawning a pod, it looks up `AGENT_IMAGE` in a ConfigMap. The fix is to recreate that ConfigMap, `agent-config`, with the new registry value.